The API key that lets Claude reach the support team's ticketing tool needs replacing, and Lucía doesn't want to wait for an Owner. She looks after Claude in #support as a Claude Tag channel manager, the Enterprise plan role for setting up specific channels.

Credentials and plugins live in access bundles, shown on the **Tools and access** tab of the channel's Configure page. In the bundle Claude created for the channel, and in any bundle she created for it, Lucía can add, rotate, test and remove credentials and turn plugins on or off. If the channel had no bundle yet, she could create one.

Whether she can rotate this key depends on where it sits. She can't edit a bundle that an Owner or a Claude Tag admin created, or a bundle that other channels share.